**Q: I wanted to call my Agent Skill `PDF_Form Filler`. I figured the name was free text, like a title. Is it?**

No, the `name` field in the YAML frontmatter of `SKILL.md` (the Skill's main file) is validated against strict rules:

* At most 64 characters
* Only lowercase letters, numbers and hyphens
* No XML tags
* No reserved words

`PDF_Form Filler` breaks the character rule three ways: it has uppercase letters, an underscore and a space. Converting it to lowercase and joining the words with hyphens gives `pdf-form-filler`, which uses only permitted characters and is far below the 64-character cap. Digits are allowed too, so `pdf-form-filler-2` also satisfies the character rule.